**Q: I keep mixing up the three reference types in a Claude API compaction block's `tool_changes`. How do they differ?**

They differ in what they point to. Under the Claude API's compact-2026-09-04 beta, `tool_changes` reports tool additions and removals for the messages that a `compaction` block summarizes.

A `tool_reference` identifies one tool by the `name` the model uses to call it, which is a tool declared in `tools` or defined by an earlier `tool_addition` block. An `mcp_tool_reference` identifies one MCP tool by `server_name` plus its `name` on that server. An `mcp_toolset_reference` has just `server_name` and refers to every tool in that MCP server's toolset.

```json
[
  {"type": "tool_reference", "name": "get_weather"},
  {"type": "mcp_tool_reference", "server_name": "tracker", "name": "list_issues"},
  {"type": "mcp_toolset_reference", "server_name": "tracker"}
]
```

Send all three kinds back unchanged with the block.